**Bedrock extra is unchanged in 1.x, so no Bedrock work, right?**

*I saw that `anthropic[bedrock]` installs the same way. Planning to bump the Python SDK from 0.x and move on.*

The extra is indeed unchanged, but the client constructors still need review. Code written for 0.x may rely on the old region fallback, so every place that builds a Bedrock client belongs on your `anthropic` Python SDK 1.x upgrade checklist. That covers both `AnthropicBedrock(` and `AsyncAnthropicBedrock(`:

```bash
rg -n -F "AnthropicBedrock("
```

Because the search is a literal substring match, it finds the async class too. For each hit, work out where the client's region comes from and whether it depended on the 0.x fallback. Include constructor calls in tests, README snippets and notebooks within the upgrade's scope.